Three nested values describe a cloud environment with limited networking in Claude Managed Agents (beta): the network setting, the cloud configuration that holds it, and the create request that holds the configuration. The Rust SDK names them, from innermost to outermost, `BetaLimitedNetworkParams`, `BetaCloudConfigParams` and `EnvironmentCreateParams`. A single import from `anthropic::types::beta::environments` covers the set.

```rust
use anthropic::types::beta::environments::{
    BetaCloudConfigParams, BetaLimitedNetworkParams, EnvironmentCreateParams,
};

let network = BetaLimitedNetworkParams::new();
let cloud = BetaCloudConfigParams::new().networking(network);
let params = EnvironmentCreateParams::new("my-dev-env").config(cloud);
```